`rbac_group_ids[]` filters `GET /v1/organizations/analytics/usage_report`, the legacy Claude Enterprise token usage endpoint, to usage attributed to specific RBAC groups. It accepts tagged RBAC group IDs, which have the form `rbac_group_...`, or bare group UUIDs. A row matches when the user belonged to any of the listed groups on the UTC day the usage occurred. Usage with no group attribution never matches. The ID in the example is abbreviated.

```http
GET /v1/organizations/analytics/usage_report?starting_at=2026-03-01T00:00:00Z&rbac_group_ids[]=rbac_group_...
```